GitLab's model evaluation team is a group that the DevSecOps company created to assess new AI vendors and new versions of models. Its purpose is to make sure GitLab is using the best tool for each task. Anthropic's customer story on GitLab describes the team as part of the company's multi-model approach, in which Claude is used.